**Every transcript has a null email. Were all these users deleted?**

*My script marks a user as deleted when `user.email_address` is `null`. On Claude Compliance API local session transcripts, that's everyone.*

The check is on the wrong endpoint. The local session messages endpoint doesn't resolve email addresses, so `user.email_address` in its `session` envelope is always `null`. There, the value says nothing about account deletion.

To attribute a session to an address, take `user.id` and join it against the local session list endpoint, or the retrieve endpoint:

```
GET /v1/compliance/apps/sessions/local/{session_id}
```

Those endpoints, also limited to Claude Enterprise organizations, can still show `null` when the account was deleted or the user no longer belongs to an organization your key can read. `user.id` is always set.